Kwame builds internal tools for a bus operator. He has a ridership CSV for each route and one question that spans all of them: which route carried the most passengers over the year? His draft loops over the routes, asks Claude about each file separately, and tries to stitch the replies together.

Code execution in the Messages API can take all the files with a single question. The tool lets Claude run the Python it writes in a container on Anthropic's side. Kwame uploads every CSV with the Files API and collects the file IDs. His program then adds one `container_upload` block for each file, each holding that file's ID, in the same message as the question.

The files are loaded onto the container, where Claude's code can open them and do the math across all the routes.